An IT manager hesitates before letting strangers submit plugins to his organization's marketplace. The check downloads their repositories, and he worries that a malicious submission could run something on his build machines.

The security model of the `validate-plugins` GitHub action in `anthropics/claude-plugins-community` addresses this concern. Step 30, the action's external plugin validation, clones each plugin into an isolated temp directory and checks out the exact pinned SHA, the commit recorded in the marketplace entry. It then runs only `claude plugin validate`, which is a static manifest check. The action's README states it directly: "No code from the cloned repo is executed."

Step 30 covers changed entries by default. It covers all external entries when the `validate-all-external` input is set, as in nightly drift detection.